**Briefing: message threads in the Messages API**

On November 2, 2026, Anthropic announced message threads, a new feature of the Messages API, and said it was available in public beta on the Claude Platform.

**What it does.** An agent that uses message threads sends its conversation once. On each later turn it sends only what is new since the last turn, and it no longer has to resend the full conversation history. The purpose is lower latency in long-running sessions.

**The reported result.** Anthropic measured the effect as time to first token (TTFT), the wait before Claude starts responding. Its announcement said that message threads was on by default for most Claude Code users and that requests with 500k to 1M tokens saw median TTFT drop by about 35%. The figure is a median, and it applies to requests in that size range.

**Where it was offered.** At the time of the announcement, the public beta covered four places:

- the native Claude Platform
- Claude Platform on AWS
- Claude in Microsoft Foundry
- Claude Models on Google Cloud (Anthropic managed)

**Pricing and limits.** Requests made with message threads are charged at standard Claude token rates. Existing rate limits apply to them as well.